On Claude Platform on AWS, look in the beta namespace of the SDK or CLI when you need a link that sends an end customer to Anthropic's Verification Portal to link their user profile. The spelling differs by language: Go uses the verb `New`, and TypeScript and Go capitalize `URL`. The names to call are:

```
CLI:        ant beta:user-profiles create-enrollment-url
Go:         client.Beta.UserProfiles.NewEnrollmentURL()
TypeScript: client.beta.userProfiles.createEnrollmentURL()
Python:     client.beta.user_profiles.create_enrollment_url()
```